An integration test suite for a PHP school-timetable assistant checks what teachers see when Claude is unreachable. Each failure test runs slower than expected, because the client quietly tries again, with pauses, before giving up. The developer wants every failure to surface on the first attempt.

The Anthropic PHP SDK retries certain errors up to two times by default, including connection errors, timeouts and 5xx responses. The `maxRetries` request option controls that count, and a value of 0 switches retries off. Placing it on the client makes it the default for all requests:

```php
use Anthropic\RequestOptions;

$client = new Client(requestOptions: RequestOptions::with(maxRetries: 0));
```

Calls made through this `$client` to the Claude API get a single attempt, so the test sees the exception without waiting through resends. The `use Anthropic\RequestOptions;` line is needed for the short class name to resolve.